**Do I really have to quit and restart Claude Code each time I tweak a plugin file? It's killing my flow.**

You don't. Run `/reload-plugins` in the session that's already open, and Claude Code applies the plugin edits you made on disk. The command prints a single `Reloaded:` line with counts.

After that, you can confirm that a skill loaded in either of two ways. One is to type its command, which has the form `/plugin-name:skill`; a `hello` skill in a plugin called `my-plugin` would be `/my-plugin:hello`. The other is to run `/plugin` and look for your plugin in the **Installed** tab.